Two bug reports for a veterinary appointment assistant on Claude Fable 5.2 look like duplicates: both quote a 400 containing ``Invalid `signature` in `thinking` block``. A triager is about to merge them.

They may have different causes, and the words after that clause decide it. If the Claude API continues with "The block is bound to a different conversation", the history was edited: the system prompt, the tool list or an earlier message changed since the thinking block was produced. That case can be cleared by stripping thinking blocks, or by resending with `thinking.block_binding.prefix_mismatch_behavior: "drop_block"` under the beta `thinking-binding-controls-2026-08-01`.

If the "bound to a different conversation" sentence is absent, the signature itself was tampered with. That is always a 400, whichever value `prefix_mismatch_behavior` holds, so `"drop_block"` does not help. The triager should check the full message in each report and keep them apart when only one contains that sentence.